**Before I connect Tseha to Claude, let me check: it's read-only, right? And what happens once it's set up?**

Right, Tseha is read-only, and it is also scoped per project. Setup as described in its Claude marketplace listing has two steps: connect it and sign in. After that, the listing says, Claude automatically pulls the organization's standards, components and tokens whenever it helps with design or front-end work. Tokens here means design tokens, the theme values for colors, typography, spacing, radius and shadows. The listing says this keeps AI-generated code consistent with the organization's system, and it ties the automatic pull to design and front-end work specifically.